**We enabled `CLAUDE_CODE_SUBPROCESS_ENV_SCRUB=1` in Claude Code. That means every secret is now hidden from Bash commands and hooks, so we can loosen our permission rules, right?**

No, keep the permission rules narrow. That setting turns on Claude Code's subprocess environment scrub, which removes credentials from the environments of subprocesses such as Bash commands, hooks, and stdio MCP servers. It has two ways to spot a credential: the variable's name (`DB_PASSWORD` looks like one) and the shape of its value (a `DATABASE_URL` containing a password does too). A secret whose name and value both look ordinary passes through untouched, and the subprocess can read it. Treat the scrub as one layer that works beside tight permission rules, never as your sole control.